Four writing rules govern the chat summary in report-builder, a skill in Anthropic's Small Business plugin, and every reporting skill in that plugin shares them. Numbers lead and words follow: Claude writes "USD 43,200, up 8% versus last year" instead of "sales were strong." Every number carries its comparison, since a figure with no baseline is a missed insight. The outlier gets named instead of being hidden behind "results were mixed." The summary contains three findings at most, and the XLSX workbook holds everything else.